**New to Claude Code permissions. How can I block all my `.env` files but still let Claude read `sample.env`?**

Add a negation after the broad rule. In Claude Code, a `Read` or `Edit` pattern beginning with `!` in a deny or ask list is a gitignore negation, which removes the paths it matches from earlier rules. Put these two entries in the `deny` list of one settings file, in this order:

```text
Read(*.env)
Read(!sample.env)
```

Every file whose name ends in `.env` is now blocked at any depth, apart from files called `sample.env`.

Order matters, since the negation only affects rules that come before it, and a `!` rule in first position does nothing. It works only against relative `path` or `./path` rules, and only those from the same source.